# Worked example: a customer's deletion clause in dpa-review

Suppose a company acting as processor receives a customer's Data Processing Agreement (DPA) that demands deletion on a very short timeline. The dpa-review skill, in the privacy-legal plugin of Anthropic's claude-for-legal repository, sets out how Claude should handle it.

**Step 1: Name the risk and the response.** The skill notes that backup and log retention make such a deadline impossible for a processor. Claude is told to apply the team's playbook position on deletion on termination and to document a backup rotation carveout.

**Step 2: Size the edit.** The skill ranks edits from small to large: a word before a phrase, a phrase before a sentence, a restructured subclause before a replaced sentence, and a sentence before the clause. If changing the stated period is enough to reach the playbook's timeline, that is the edit to make for the deadline. The entire clause is replaced only if the customer's version sits so far from the team's position that surgical edits would be harder to read than a fresh draft. The transmittal must then disclose the replacement, and the skill offers this model wording: "We've replaced §8.2 rather than marking it up because the changes were extensive. Happy to walk you through the delta."

**Step 3: Write it up.** In the review memo, deletion gets a short, self-contained block in deviation-memo format. The block covers the customer's language, the playbook's position, the gap, the risk and the proposed redline language.

**Step 4: Plan for refusal.** Under "If they won't move", the memo lists the deletion fallback from the config CLAUDE.md, or escalation routing if the team has recorded none.